A construction project manager relies on an AI notetaker in weekly site meetings. He suspects the crew keeps repeating background information, but he has no appetite for overhauling his tools. He wants one modest next step.

The "Tool or teammate?" exercise in Claude Academy's course Building Effective Human-Agent Teams fits. It works for any AI tool a team relies on: a chat assistant, a meeting notetaker, or the AI built into documents all count. He names the notetaker and its use in the exercise prompt, then answers three questions about its sign-in, its memory of goals, and its access to shared spaces.

The prompt ends by asking for three things: which the tool is today (personal tool or closer to a teammate), what the team is probably re-explaining or losing as a result, and the smallest change that would move it one step toward teammate. He notes that smallest change.